A customer emails Diego, an account manager at a software reseller, to say that her job title has changed. Diego wants to check what HubSpot currently holds for her and then correct that one field through the API.

Both steps use a single path in the HubSpot CRM API, as listed in the hubspot-api reference in Anthropic's claude-tag-plugins repository. `GET /crm/v3/objects/{type}/{id}` reads one record and accepts the params `properties`, `propertiesWithHistory`, `associations`, `archived` and `idProperty`. `PATCH /crm/v3/objects/{type}/{id}` updates one record; its body is `{properties}` and its param is `idProperty`.

Since `jobtitle` is not among the contact properties returned by default, Diego names it in the read:

```
GET /crm/v3/objects/contacts/{id}?properties=email,jobtitle

PATCH /crm/v3/objects/contacts/{id}
{"properties": {"jobtitle": "Head of Procurement"}}
```